Letting an agent loose on untrusted code calls for two safeguards: a working directory it is confined to and an allowlist of permitted commands. They apply to the Claude Platform coding pair of text editor and bash, whose calls are executed on the client, so access to files and commands is in the application's hands. The situation is different for the code execution tool, which runs on the server side and needs no sandbox managed by the client.